Kwame leads a logistics team and wants shipping code to production split into a few small steps that any teammate can follow in Claude Code, each step knowing what the previous one did.

The "Complete Deployment Workflow" example in advanced-workflows.md, from the plugin-dev plugin's command-development skill (anthropics/claude-plugins-official), is a model for this. It chains four slash commands that share one state file, `.claude/deployment-state.local.md`. Each of the first three ends by naming the command to run next:

- The initialize command ends with `Next: Run /deployment-validate`.
- `/deployment-validate` ends with `Next: Run /deployment-execute`.
- `/deployment-execute` ends with `Cleanup: /deployment-cleanup`.
- `/deployment-cleanup` removes the state file and finishes the workflow.

The example is meant to demonstrate state management, sequential execution, error handling and clean separation of concerns across multiple commands. Kwame's teammates follow the prompts from one command to the next, while the shared file carries the deployment's details.